Keys in the Default Workspace once showed no workspace ID at all in Anthropic Admin API responses. On API version `2023-06-01` they came back with `workspace_id` equal to `null`, exactly like keys that cover all workspaces. Version `2026-10-21` ends that overlap: a Default Workspace key now reports its workspace's actual ID, as any other workspace's key does. The top-level `workspace_id` is gone from list, retrieve and update responses, so any `null` check written for the older version needs rethinking. The ID now sits in `scope.workspace_id`, inside the new `scope` field.